**Looking inside one session's sandbox**

A backend developer asks what an attacker would find if they controlled the agent's shell: which credentials sit nearby, and what watches the traffic?

In the openshell-policy architecture in anthropics/claude-quickstarts, each Claude Managed Agents session gets one NVIDIA OpenShell sandbox. It contains three things:

- **A supervisor with an L7 proxy**, using Landlock and seccomp and producing OCSF events. It enforces the policy outside the agent's process.
- **`ant beta:worker run`**, which holds only the session token. `on-work.sh` passes that token on stdin, and the worker reaches only the session's own API routes.
- **The agent's bash and file tools**, which send proposals (requests for network rules) to the supervisor via `policy.local`.

The environment key and the gateway client certificate are held by the sandbox host, while the worker has the session token only.